Before defining your own types for a declined agent turn, find the schemas that Claude Managed Agents uses for refusals in session events. A refusal there ends the turn, sends the session idle and is reported through `session.status_idle`. The Claude API reference keeps the relevant definitions on `beta/sessions/events`, separate from the Messages API's `refusal_stop_details` on `messages`. The two names to search for are `beta_managed_agents_session_refusal_stop_details` and `beta_managed_agents_session_refusal`.